**Python Agent SDK: how do I register an approval handler?**

*Minimal code, please.*

In the Python Claude Agent SDK, write an async function with three parameters (the tool name, the tool's input and a context object). Pass it to `ClaudeAgentOptions`, imported from `claude_agent_sdk`, as `can_use_tool`:

```python
from claude_agent_sdk import ClaudeAgentOptions


async def handle_tool_request(tool_name, input_data, context):
    # Prompt user and return allow or deny
    ...


options = ClaudeAgentOptions(can_use_tool=handle_tool_request)
```

The function body is where you prompt the user and return an allow or deny result. Claude's approval requests and clarifying questions both reach this function. With SDK versions before 0.2.140, also register a `PreToolUse` hook that returns `{"continue_": True}` to keep the input stream open for the callback.